**Quick comparison please: who hosts what under each Claude Managed Agents option?**

Claude Managed Agents offers three options. Sandboxes are the isolated workspaces where tools run, and the service is the API, agent loop, and storage.

| Option | Sandboxes | Service | Model |
| --- | --- | --- | --- |
| Cloud sandboxes (default) | Anthropic | Anthropic | Anthropic |
| Self-hosted sandboxes | You | Anthropic | Anthropic |
| Self-hosted Managed Agents | You | You | Anthropic, or a provider that you choose |

By default, Anthropic hosts all three. Self-hosted sandboxes hand you the sandboxes and nothing else. Only self-hosted Managed Agents puts the service in your hands as well, and it is the only option of the three where the model can run at a provider you pick.